**Where's the "send test event" button for `external_key.failed`? I want to fire one at my handler before launch.**

No such test event exists. In Claude API organization webhooks (beta), the two events for customer-managed encryption keys, `external_key.failed` and `external_key.recovered`, start only from a real refusal: your key management service (KMS) has to actually refuse Anthropic's use of the key.

You can still write the handler against the event's shape. It has `type` set to `event`, an `id`, a `created_at` time, and a `data` object. Inside `data` are the event `type`, the key's `id` (it starts with `ekey_`), and your `organization_id`.